How many versions has an agent accumulated in Claude Managed Agents? A Go program can count them by walking an iterator that pages automatically: advance with `Next()`, read each item with `Current()`, and inspect `Err()` after the loop so that a failure is caught. The Go SDK builds this iterator from the agent's ID through the beta method `client.Beta.Agents.Versions.ListAutoPaging`, with empty `anthropic.BetaAgentVersionListParams{}`.

```go
count := 0
iter := client.Beta.Agents.Versions.ListAutoPaging(ctx, agent.ID, anthropic.BetaAgentVersionListParams{})
for iter.Next() {
    version := iter.Current()
    fmt.Printf("found version %d\n", version.Version)
    count++
}
if err := iter.Err(); err != nil {
    panic(err)
}
fmt.Println(count)
```